**I'm new to message threads in the Claude Messages API. My async tool finished, I sent its result, and I got `thread_not_found`. Did I lose the result, or can I still get it to Claude?**

You can still deliver it. Take your own copy of the conversation and replay it in a new create request, the kind of request that starts a thread, with the result included. A create request accepts every result that a request without `thread` accepts.

Keep that recovery path available after the first replay, because the 404 error can come back. The new thread can expire too, and on some threads each request with a later result returns `thread_not_found` again. If most of your late results would outlive their thread, send the conversation without `thread`.